Web search and web fetch in Claude Managed Agents (beta) accept only part of the configuration that the Messages API versions of these tools accept.

| Field | In Claude Managed Agents |
| --- | --- |
| `allowed_domains` | Available |
| `blocked_domains` | Available |
| `max_content_tokens` | Available |
| `user_location` | Available |
| `max_uses` | Not available |
| `citations` | Not available |
| `cache_control` | Not available |

The available fields are set once in the agent toolset's `configs` array.